"Trust is architectural, not accidental," Twilio's Michael Carpenter said of a catch in the development system he built with Claude Code. A round of chaos validation checked whether the system would recommend operations triggering billable API activity, and the issue was caught, though by his account nobody had thought to test for it specifically. His explanation was that the design already encoded a principle: financially consequential operations need human approval. The principle lived in the Feature Factory's four-tier risk model, through which he said all tools, operations and decisions passed for the next 90 days.